The 120-character query limit in Anthropic's DeepResearch Bench II research runs of November 3, 2026, shortened any longer search at the last whole word, and the agent was told about it. Models hit the limit at different rates. Pre-release Claude Fable 5.2 had 57% to 59% of its searches cut, Claude Sonnet 5.5 had 49%, and the other settings (Claude Opus 5.5 and Claude Fable 5.1) had 26% to 31%. Comparing runs of the same task, Fable 5.2 did not score lower when more of its searches were cut.